`/v1/organizations/spend_limit_increase_requests` is the base path for the increase requests resource of the Spend Limits API, which serves Claude Enterprise organizations only. The resource lists the requests members have made for a higher spend limit, supplies the context an admin needs in order to decide, and records an approval or a denial for each request.

```
GET  /v1/organizations/spend_limit_increase_requests
GET  /v1/organizations/spend_limit_increase_requests/{id}
POST /v1/organizations/spend_limit_increase_requests/{id}/approve
POST /v1/organizations/spend_limit_increase_requests/{id}/deny
```